# Why a prompt cache hit depends on an identical prefix

Prompt caching is supported on all active Claude models, and one mechanism explains much of its behavior. The key for a cache entry is a cryptographic hash of the prompt up to the cache control point, the block marked with `cache_control`. Only a request whose prompt is identical up to that point can access the entry.

Identity is necessary, but it is not enough. Two organizations that send the same prompt never share a cache, and on some platforms separate workspaces inside one organization are isolated from each other too.

## Consequences for placement

Cache writes happen only at the marked block. A breakpoint on the last block that never varies produces one entry that all later requests read, which is why a single breakpoint usually suffices. A breakpoint on a timestamp or on the user's arbitrary input is safe but unproductive: every request writes a fresh entry, and none is ever hit. The breakpoint belongs before such a block.

## Changes that are easy to overlook

Some edits disturb the cache without touching the instruction text.

- **Thinking configuration.** It is rendered into the prompt. Switching thinking modes, or altering the budget in extended mode, invalidates cached message prefixes and can invalidate cached system prompts and tools as well.
- **Effort.** A different `output_config.effort` value can have the same effect.
- **Images.** Caching works with vision, but changing whether the prompt contains images breaks the cache.
- **Tool use.** Caching works with tools, but modifying the tool use settings breaks the cache.

An application that wants reliable reads holds these settings constant across the requests that are meant to share an entry.